A teammate messages Arjun, the DevOps engineer on a video-streaming team, to say that nothing seems to be happening with her background Claude Code work. Arjun first wants to know whether the process that hosts that work is even alive.

He asks her to check the supervisor, the Claude Code process that hosts background sessions:

```bash
claude daemon status
```

The command prints four diagnostic details about the supervisor: its state, its version, its socket directory, and its worker count. It exits with code 1 if the supervisor isn't running, which also makes it usable in a health-check script:

```bash
claude daemon status || echo "supervisor is not running"
```